Reviewing a manufacturer for a lending committee, a credit officer needs to know whether sales have been rising, whether profits per sale have been thinning, and how much debt the company carries. Analysts' forecasts alone do not show that history. The `/research-equity` command in the partner-built LSEG Financial Analytics Plugin, found in Anthropic's financial-services GitHub repository, includes a step for historical fundamentals.

In that step, the command calls `qa_company_fundamentals` for the last 3-5 fiscal years. It extracts four things from the result: revenue growth, margin trends, leverage and earnings trajectory. These line up with the officer's questions, since revenue growth tracks sales, margin trends track profitability, and leverage reflects reliance on debt. The figures feed the historical financials summary in the final research note, which sits alongside the consensus estimates table.